A school district's developer gives a timetable agent a new ability: checking which classrooms have projectors. She adds the tool, starts a session, and watches the agent ask for room data that never arrives. Her worker is up and claiming sessions, so she expected an answer.

A running worker is not enough. With a Claude Managed Agents self-hosted worker (beta), a custom tool call gets its result only when some worker or client serves that particular tool. If none does, the session sits `idle` with the stop reason `requires_action`.

The fix is to serve the projector lookup from one of those two places, either a worker or a client. She should also rule out the other cause of the same state, which is a call that needs her tool confirmation.